**How a host knows whether to auto-approve, confirm or retry**

A host assumes the worst about an MCP tool unless hints tell it otherwise, because the hints start out unset. It may auto-approve a tool with no side effects, flagged `readOnlyHint: true`. Deleting or overwriting, flagged `destructiveHint: true`, brings a confirmation dialog. A retry after a transient error may happen when `idempotentHint: true` marks the call safe to repeat, and a network indicator may appear when `openWorldHint: true` signals contact with the web or APIs. The tool-design reference of the `mcp-server-dev` plugin's `build-mcp-server` skill describes these four UX hints as tool annotations.